An IT lead at a food equipment plant is deciding whether to connect Claude to the company's ERP system, Infor M3. His question is whether a manager could talk Claude into changing live data simply by saying "yes, go ahead".

The ERP connector file of the Claude for Manufacturing plugin answers that it should not happen. M3 falls under the same write guard as Oracle NetSuite, set out in `approval-gates.md`. The file contains a record-by-record table of permitted M3 calls, such as `MMS200MI_SearchItem` for the part master and `PPS200MI_LstLine` for purchase orders. It then states: "No skill calls any M3 transaction outside the table above", and adds that this holds with approval or without. A manager's consent therefore does not widen the list of transactions that a skill may call.